**Lecture notes: what one support ticket teaches about agent memory**

A short exchange illustrates the idea behind the memory tool on the Claude API, available on Claude 4 and later models. A user asks for help answering a customer service ticket. Claude lists the `/memories` directory, where memory files are kept, and finds two of them: `customer_service_guidelines.xml` and `refund_policies.xml`. It opens the guidelines file and draws on what is stored there to help craft a response.

Notice what entered the conversation. Claude received a short listing and the contents of one file, and the refund policies stayed in storage during that exchange. This pattern is called just-in-time context retrieval: an agent writes its knowledge to memory files and reads it back on demand instead of loading everything relevant at the start. The benefit grows with session length, because a long-running agent would otherwise overwhelm its context window, the working text available to the model. Reading selectively keeps that window focused on the current task.

Claude only requests these reads. The developer's application runs them against storage it controls.

The same mechanism serves three kinds of need, each of which can be pictured in a support setting.

- *Project context across sessions.* An agent rewriting reply templates over several sessions can note its progress and continue from there.
- *Lessons carried forward.* Feedback on a reply, or a decision made about one ticket, can inform the handling of new ones.
- *A growing knowledge base.* Guidelines and policies can accumulate as files over time without all being held in the context window.